**Important Issues and Minor Issues in the Deck Check Report**

Important Issues and Minor Issues are two sections of the Deck Check Report template in the ib-check-deck skill, part of the Pitch Agent plugin in Anthropic's anthropics/financial-services repository. Important Issues holds Language Polish entries: issue type, slide, current quoted text and a suggested replacement. Minor Issues holds Formatting entries: issue type, slide, and a description and fix.

```markdown
### Language Polish
1. **[Issue type]** (Slide X)
   - Current: "[quoted text]"
   - Suggested: "[replacement]"

### Formatting
1. **[Issue type]** (Slide X)
   - [Description and fix]
```